**Q: Want bare agent names from `ant`, one per line. YAML output keeps giving me a list. Fix?**

Add `--raw-output`. In the Claude API's `ant` CLI, `--format yaml` gathers the items of a list, or the events of a stream, into one YAML list. That shape is meant for YAML parsers, which can read it directly.

When you combine `--format yaml` with `--raw-output`, strings picked out by `--transform` (the flag that selects parts of a response with a GJSON path) are printed as plain lines instead:

```bash
# One YAML list, for a parser
ant beta:agents list --format yaml

# Plain lines, one name each
ant beta:agents list --transform name --format yaml --raw-output
```

Agents are in beta, which is why the resource carries the `beta:` prefix.